**Q: The Zoom plugin for Claude has several skills that touch audio and webhooks. How is Claude supposed to decide when a transcription request belongs to `scribe` and when it goes elsewhere?**

The `scribe` skill in the partner-built Zoom plugin, the reference for Zoom AI Services Scribe, gives Claude a routing guardrail. A request to turn uploaded or stored media into text goes to `scribe` first. A request for live meeting media, without file-based upload or batch jobs, goes to the `rtms` skill.

Two other skills are chained alongside it. When the user needs the Zoom REST API inventory for AI Services paths, Claude chains `rest-api`. When the user needs webhook signature patterns or generic HMAC receiver hardening, chaining `webhooks` is optional.